**No verification, same capabilities**

A two-person studio making a chess-training product hears about Claude Mythos 5.2 and plans its analysis engine around it. The studio has never been through any Anthropic verification program, and the launch date is fixed.

Claude Mythos 5.2 (`claude-mythos-5-2`) is available only to organizations verified through Anthropic's verification programs, the Cyber Verification Program being one example. Without that verification, the studio cannot use it.

Nothing is lost in capability, though. Claude Fable 5.2 (`claude-fable-5-2`) has the same capabilities as Mythos 5.2 and is open to all customers; it is Anthropic's most capable model with general access. Both models keep adaptive thinking always on. The developers replace `claude-mythos-5-2` with `claude-fable-5-2` in their plan and continue building.